Computing a control chart requires each measurement exactly as the gage wrote it. A joined file cannot promise that, since its normalization ladder rewrites keys and a row may have been shifted into a mismatch class along the way. In the claude-for-manufacturing plugin this is why `ncr-writeup` and `root-cause-capa` open the raw quality export. As-recorded values are one of two things, alongside high-frequency sensor traces, for which the plugin's consolidated dataset is declared not authoritative.